The Amass Connector for Claude exposes 14 tools in total. Six are search tools, one for each of its data collections, called Cores. Another six retrieve a record from each Core:

```
get_amass_biomedcore_record
get_amass_drugcore_record
get_amass_genecore_record
get_amass_patentcore_record
get_amass_regulatorycore_record
get_amass_trialcore_record
```

The remaining two tools are `get_amass_regulatorycore_document_section` and `send_feedback`.